# Code review: a script meant to export every federation issuer

A teammate submitted this shell command with the description "dumps all federation issuers, past and present." It calls the Claude API's beta List Federation Issuers endpoint.

```bash
curl "https://api.anthropic.com/v1/organizations/federation_issuers?limit=500" \
    -H 'anthropic-version: 2026-10-21' \
    -H "Authorization: Bearer $ADMIN_API_KEY"
```

**Comment 1, credential.** The variable holds an Admin API key, which this endpoint does not take. Swap in an OAuth access token with the `org:admin` scope, issued by `ant auth login --scope org:admin` or by a workload identity federation rule.

**Comment 2, page size.** `limit=500` is out of range. The parameter sets results per page, its ceiling is 100, its floor is 1, and leaving it off gives 20.

**Comment 3, single request.** One call returns one page. To collect everything, take the opaque `next_page` cursor from each response, pass it as `page` on the next call, and finish when `next_page` comes back null.

**Comment 4, archived issuers.** The description promises past issuers too, yet `include_archived` defaults to false, which excludes archived ones. Set `include_archived=true`.

**Comment 5, headers.** No change is needed. `anthropic-version` (a string) and `anthropic-beta` (an array of `AnthropicBeta` values) are both optional.

The revised script uses `jq` to read the cursor:

```bash
page=""
while true; do
  resp=$(curl -s -G https://api.anthropic.com/v1/organizations/federation_issuers \
      --data-urlencode "limit=100" \
      --data-urlencode "include_archived=true" \
      ${page:+--data-urlencode "page=$page"} \
      -H 'anthropic-version: 2026-10-21' \
      -H "Authorization: Bearer $OAUTH_TOKEN")
  echo "$resp" | jq -c '.data[]'
  page=$(echo "$resp" | jq -r '.next_page // empty')
  [ -z "$page" ] && break
done
```